The SpotDraft plugin for Claude, which connects Claude to a SpotDraft contract workspace, names its intended users in its marketplace listing. It is described there as "built for legal, sales, and ops teams who live in SpotDraft daily and want contract context without leaving their workflow." The three groups named are legal, sales and ops.